**Q: What does an MCP state handle look like on the wire? Example please.**

In the explicit-handle pattern of SEP-2567, the Model Context Protocol proposal created 2026-03-11, a handle is an identifier returned by a creation tool. A `tools/call` to `create_basket` produces it:

```jsonc
// → tools/call
{ "name": "create_basket", "arguments": {} }

// ← result
{ "content": [{ "type": "text", "text": "Created basket bsk_a1b2c3" }],
  "structuredContent": { "basket_id": "bsk_a1b2c3" } }
```

The model then threads the handle through later calls:

```jsonc
// → tools/call
{ "name": "add_item",
  "arguments": { "basket_id": "bsk_a1b2c3", "sku": "shoes" } }

// → tools/call
{ "name": "checkout",
  "arguments": { "basket_id": "bsk_a1b2c3" } }
```

None of this extends the protocol. `basket_id` is an ordinary string field in `structuredContent` and an ordinary string argument to `add_item` and `checkout`.